A junior engineer at a tutoring company has to add a step to a sequence of Zoom calls, and the new step needs data that an earlier one fetched. He wants to know what to write and where the earlier data ends up.

The sequence runs through `executeWithDegradation`, an example backend pattern in the authorization-patterns reference of the partner-built Zoom plugin for Claude (`anthropics/knowledge-work-plugins`). Each operation is an object with four fields: a `name`, a `required` boolean, a `requiredScopes` array of OAuth permissions, and an async `execute(token, previousResults)` function. A permitted operation runs and its outcome is recorded:

```javascript
const result = await op.execute(accessToken, results);
results.push({ name: op.name, success: true, data: result });
```

The `results` array is passed to every `execute` call as its second argument, so his step can look up the earlier entry by name and read its `data`:

```javascript
const meeting = prev.find(r => r.name === 'getMeeting').data;
```